A university IT developer sends a weekly usage email and notices that message totals shifted between two columns. The numbers come from List User Activity in the Claude Enterprise Analytics API, specifically the `chat` and `sessions` objects inside `chat_cowork_unified_metrics`.

The session rule announced on November 20, 2026 can explain the shift. In chats that it has reached, a session begins the first time on a UTC day that Claude successfully runs a Bash command, creates a file, or edits a file. Messages count in `chat` before that moment and in `sessions` after it, so `message_count` can be higher or lower in each object.

In most chats, `connectors_used_count` and `distinct_connectors_used_count` split the same way as messages. Summing the two objects does not guarantee the old figure, because each connector total can be higher or lower across both.